An observability engineer turns on JSON audit logging for agent sandboxes and then finds no log file anywhere.

The openshell-policy reference in anthropics/claude-quickstarts met the same result on NVIDIA OpenShell 0.1.2's docker driver. With `ocsf_json_enabled` set, nothing appeared on disk. The supervisor container runs on a read-only root and cannot create `/var/log/openshell-ocsf.*.log`, and the workload container cannot create it either.

The reference's audit collector reads the gateway's stream instead. Each supervisor streams its decisions to the gateway as OCSF events in a one-line shorthand, and this command follows that stream:

```
agentpolicy collect-audit
```

It watches every sandbox labelled `app=openshell-policy` and appends allowed decisions to `state/ocsf/<profile>/<session>-gateway.jsonl`. Where a supervisor does write the JSON files, `agentpolicy ingest-ocsf` stores them the same way.